**Q: Everything we ship runs through Claude Platform on AWS. One service makes plain Messages API calls and another is a managed agent. Can both be kept off certain websites?**

Both can. Claude Platform on AWS supports web domain restrictions for the `web_search` and `web_fetch` tools through each API, and for all models. The difference is maturity: the Messages API has Available status, while Managed Agents is in Beta.

In the Messages API service, set `allowed_domains` (the only hosts the tool may reach) or `blocked_domains` (hosts it may never reach) on the tool in the request. In the managed agent, put the same fields on the toolset's `web_search` and `web_fetch` entries and send the `managed-agents-2026-04-01` beta header.